A consultant prototyping a tool for analysts wants each helper agent's work visible in its own tab instead of mixed into one long chat. Deal Desk, the Claude Managed Agents workshop sample in anthropics/cwc-workshops, does this: a coordinator agent delegates to four research sub-agents in parallel, and the UI lets a user tab into each sub-agent's thread.

Two routes in the `solution/` app support it. `app/api/session/[id]/threads/route.ts` calls `threads.list` to list the sub-agent threads for the tab row. `app/api/stream/[id]/thread/[threadId]/route.ts` takes the per-thread `threads.events.*` calls and streams them as server-sent events (SSE).

The first route tells the UI which tabs exist, and the second supplies the events of a single thread, identified by `threadId`. She can read both as a reference, keeping in mind that the code is not maintained.